Writing a real estate listing description and drafting social posts are both tasks covered by one plugin in the Claude marketplace. The same plugin makes listing videos from a user's photos and clips, and the writing is offered in addition to that video work. Its name is Just Listed, and it handles the description, the posts and the video.